Before reorganizing his team's Confluence handbook, an engineering manager needs three inventories: everything nested beneath the handbook's top page, the files uploaded to that page, and the tutorials in his team's space. Each is one query in Confluence Query Language (CQL), taken from the examples in the confluence plugin's API reference in Anthropic's claude-tag-plugins repository. Suppose the top page's ID is 12345.

All descendants of the page:

```
ancestor = 12345
```

Attachments on the page:

```
type = attachment AND container = 12345
```

Pages filtered by space key and label:

```
type = page AND space = ENG AND label = "howto"
```

The last query uses the space key `ENG` and the label `howto`; he substitutes his own. He sends each as the `cql` parameter of the v1 `GET /rest/api/content/search`, because the Confluence Cloud v2 API has no search endpoint.